**Can an existing computer use integration stay as it is?**

Yes, provided that the model is one of those listed for the tool version it sends. Nothing needs editing in a `computer_20251124` or `computer_20250124` integration, both beta, while that holds. The answer changes with a target model like Claude Opus 5.6, which does not accept these earlier versions. Before pointing requests at such a model, upgrade, and ship the header, `tools` entry and agent loop changes as one set rather than piecemeal. The tool type to upgrade to is the toolset `computer_toolset_20260801`.